**Which prompt cache duration makes sense for batch jobs on Claude? I've been thinking in terms of five minutes.**

Consider the 1-hour cache duration instead. The Message Batches API processes requests asynchronously, and a batch can take longer than 5 minutes to get through; most complete within 1 hour, and the expiry deadline is 24 hours. When the requests in a batch share context, such as the same instructions or the same document, prompt caching with the 1-hour duration can give better cache hit rates, meaning more requests reuse the cached content. One related restriction: cache pre-warming with `max_tokens: 0` isn't supported inside a batch and returns a validation error.